Barcode scanning, ID capture and smart label capture are the three areas named in one Claude marketplace plugin listing for work with the Scandit Data Capture SDK. For these areas, the listing says, the plugin's AI agent skills cover choosing a product, documentation and guides to implementation. Someone adding barcode scanning with that SDK, for example, would look to the plugin called Scandit SDK for these skills.